**Second and third opinions on the same diff**

One reviewer can miss a lock-ordering bug that another pass would catch. To get separate passes in Claude Managed Agents (beta), the lead agent hands an identical review brief to several read-only reviewer threads. Threads share the container and filesystem but not their conversation history, so all of them read the same files without sharing context. No duplicate reviewer definitions are required, because one rostered agent can be spawned repeatedly. This fits code changes; an agent that answers questions one at a time should not get a roster of extra checkers, since every added pass multiplies the cost of each answer.